When a surveyor uploads field notes, a mapping firm's backend should set an agent to work on them in a single step. The developer would prefer not to open a conversation and then post the instruction separately.

With the Python SDK and a self-hosted Claude Managed Agents server, `initial_events` carries the first message inside the create call. The client reads `ANTHROPIC_BASE_URL` and `ANTHROPIC_API_KEY` for the server's address and key.

```python
import os

from anthropic import Anthropic

client = Anthropic()

session = client.beta.sessions.create(
    agent=os.environ["AGENT_ID"],
    environment_id=os.environ["ENVIRONMENT_ID"],
    initial_events=[
        {
            "type": "user.message",
            "content": [
                {"type": "text", "text": "Sort the field notes by site."}
            ],
        },
    ],
)
print(session.id)
```

The printed ID starts with `sesn_`. The agent begins immediately, and built-in tools such as `bash` run on a worker that serves the chosen environment.